**Richpanel AI in Numbers**

Richpanel is a helpdesk staffed by AI support agents, and Richpanel AI is its connector in the Claude marketplace. The figures below come from Richpanel's listing.

**More than 3,000 brands** run customer support on Richpanel. Kimberly-Clark, Aeons, Pela, Lomi, Lashify, Shinesty, Jones Road and Ridge are among them.

**Over $14 billion** is the yearly revenue that Richpanel customers generate together.

**12.6 million AI conversations** were handled in the 90 days through October 5, 2026. Across them, Richpanel reported processing more than 700 billion tokens, or 735 billion.

**Four kinds of order and subscription work** appear among the uses Richpanel names: order tracking and "where is my order" questions; returns, exchanges and refunds; subscription changes, pauses and cancellation saves; and order edits such as address changes and size and color swaps.

**Three things** can be inspected when a user asks the connector why Richpanel's AI did what it did on a conversation: every tool it called, what was approved or gated, and why it stopped.

**21 tools** come with the connector. Ten of them work on conversations and tags: `send_message`, `create_draft`, `add_private_note`, `assign_conversation`, `snooze_conversation`, `update_conversation`, `update_conversation_status`, `create_tag`, `add_tags_to_conversation` and `remove_tags_from_conversation`. The other eleven are lookup and analytics tools.